A user who has not yet configured a practice profile can still try a trademark triage in Anthropic's claude-for-legal repository. Generic assumptions stand in for the missing profile: the risk appetite is middle, the role is lawyer, and the jurisdiction is the US, covering the USPTO and common law. No playbook is assumed, so a full analysis replaces any comparison with a position list. Saying the word "provisional" to the ip-legal plugin's `/clearance` skill starts this kind of run, which the skill calls provisional mode.